Wen runs recruiting and has spent weeks discussing an unannounced reorganization with Claude and three colleagues. He has heard that Claude remembers things across the workspace, and he wonders whether a planned role change might slip into an answer given to an engineer elsewhere.

Because those conversations happen in a private channel, Claude Tag's memory of them stays there. Claude has two places to save what it learns. Workspace notes hold what it has saved in public channels, and a channel's own notes belong to that channel. Anything learned in a private channel is saved only to that channel's notes and never to workspace notes, so confidential context cannot surface in someone else's channel. Wen's part is to keep the reorganization work in the private channel; from other channels or DMs, Claude acts as though that memory does not exist.